**Devices that left the admin console before Claude Desktop 2.37337.0**

From version 2.37337.0, Claude Desktop returns a device to the Enterprise Admin Console's configuration at launch when the profile lacks a key restricting the deployment mode. That includes devices that had already moved off the console while running an older release. Timing therefore matters: the restriction belongs in the profile ahead of the update, and the key to add is `disableDeploymentModeChooser`. An administrator who misses that window can still deploy a key, which applies the next time the device launches the app.